**Q: CSS or JavaScript for animations, per FRONTEND_AESTHETICS_GUIDE.md?**

CSS where possible, with JavaScript allowed when it is needed. The `<use_animations>` block of this guide, found in Anthropic's archived repository `anthropics/riv2025-long-horizon-coding-agent-demo`, tells Claude: "Favor CSS-only solutions where possible, and when JavaScript is needed, keep it concise and modern." CSS-only is thus a preference and JavaScript is not banned. The same passage also says which animations deserve the effort: Claude should focus on high-impact ones that enhance the visual experience of the frontend it is generating.